**Q: I assumed a Claude Agent SDK session ignores the settings files on my disk. Why is it picking up my `.claude/settings.json`?**

With default options, the agent loads the same user, project and local settings files as the Claude Code CLI. The option that controls which filesystem settings load is `settingSources` in TypeScript and `setting_sources` in Python. List only the sources you want, or pass `[]` to skip all three.

This TypeScript example loads the project's shared settings and skips the user and local ones:

```typescript
const options = {
  settingSources: ["project" as const],
};
```

The same list also decides which CLAUDE.md files load, so narrowing it affects those as well as the permission rules and hooks held in settings files.